**Limiting where Claude's shell commands write and connect**

When Claude runs a shell command in Claude Code, that command may try to write files or connect to a website or server. You can have your operating system limit both actions, so that it controls which locations the command writes to and which network hosts it reaches. The Claude Code feature that provides these operating-system limits on shell commands is named Bash sandboxing.